**Q: My mod's `/grade` command calls `$.model.complete` and says "Passed" if the reply starts with `PASS`, otherwise "Try again". How do I test both outcomes when a model could say anything?**

No model runs in a Claude Code mod test, so you choose the reply. Register a stub (a hook that answers in Claude Code's place) for `model.complete`, then run the command:

```typescript
on('model.complete', () => ({
  value: {
    isAnswered: true,
    text: 'PASS\nNice sentence.',
    usage: { input_tokens: 10, output_tokens: 5, cache_read_input_tokens: 0, cache_creation_input_tokens: 0 },
  },
}))

const answer = await $.command.run({ command: 'grade', args: 'The cat sat on the mat.' })
expect(answer.text).toBe('Passed')
```

The reply your hook receives is the object under `value`. Cover each branch with its own test: add a second one whose stub returns a `text` starting with `FAIL`, and expect `Try again`.